Shoppers in a furniture configurator often change their minds while renderings are being prepared. After the agent's turn halts, the developer holds every new instruction in a queue until all background work finishes, which makes the app feel frozen.

The queue is often unnecessary. In Claude Managed Agents (beta) with async tools, scripts started by the agent usually stay open after a stop. When the next message is one that leaves scripts open, the agent can read it before they end. On the primary thread, that covers a refusal, a `billing_error`, the tool use and compaction limits, and other `exhausted` errors from a model request.

Some sends still fail and need handling. The API rejects a message while the workspace doesn't allow the session's inference geography, and a message at the budget gets a 400 error.